**Worked example: joining audio and muting with the Zoom Windows Meeting SDK**

The Zoom plugin's Windows Meeting SDK architecture guide sets up audio in a `main.cpp` function named `SetupAudioFeatures`. It assumes an existing `meetingService` and a listener class called `AudioEventListener`.

```cpp
IMeetingAudioController* audioCtrl = meetingService->GetMeetingAudioController();
if (!audioCtrl) {
    std::cerr << "Failed to get audio controller" << std::endl;
    return;
}

audioCtrl->SetEvent(new AudioEventListener());

SDKError err = audioCtrl->JoinVoip();
if (err == SDKERR_SUCCESS) {
    std::cout << "[AUDIO] Joined VoIP successfully" << std::endl;
}
```

The opening lines fetch the audio controller and leave the function with an error message when the pointer comes back null. `SetEvent`, whose parameter is an `IMeetingAudioCtrlEvent* pEvent`, registers the listener. `JoinVoip()` then connects to VoIP audio, and the code compares its `SDKError` result with `SDKERR_SUCCESS`.

Muting comes next:

```cpp
audioCtrl->MuteAudio(0, true);
audioCtrl->UnMuteAudio(0);
audioCtrl->MuteAudio(0, false);
```

According to the guide, the first call mutes the local user, who can be named by user ID 0 or by their own user ID. The second call unmutes that user. The third, the guide says, mutes all participants and is host only: there user ID 0 stands for everyone, and `false` stops participants from unmuting themselves.

That second argument is the `allowUnmuteBySelf` parameter in the declaration `MuteAudio(unsigned int userid, bool allowUnmuteBySelf = true)`, so it is `true` when omitted. `UnMuteAudio(unsigned int userid)` has no such flag. On `IMeetingAudioController`, `SetEvent`, `JoinVoip`, `MuteAudio` and `UnMuteAudio` are all declared pure virtual, and each returns an `SDKError`, although this example inspects only the result of `JoinVoip()`.